**First apply of `anthropic_beta_claude_tag_slack_workspace`**

`anthropic_beta_claude_tag_slack_workspace` is a Terraform resource for a Slack workspace that is already set up in Claude Tag, such as one that an organization owner connected. It manages that workspace's settings through the Claude Tag API, which is in beta and restricted to Claude Enterprise organizations. Write each setting that you want to keep, or import the workspace instead. Its first apply clears stored settings that `settings` leaves out. They can't be restored, and the clearing can turn Claude on or off.